Who produces which row of the timeline? The engineer behind an auction-price assistant needs to know, because her trace shows Claude's side of each call but nothing from her own valuation function.

In a Messages API OpenTelemetry trace, spans (individual steps) come from two emitters. The Claude API emits:

- the `anthropic.messages.create` server span
- an `anthropic.model_request` span under it for each model request
- a tool span for each use of a server tool or MCP connector tool that the API runs

The Anthropic SDK in the application emits:

- each request's client span
- `anthropic.messages.tool_runner`, for the helper that runs your tools and returns their results to Claude
- `anthropic.custom_tool_use`, for your own tools

Her missing rows are SDK spans, which require SDK tracing to be set up. With SDK and API tracing both configured, a request's spans appear in one trace.